Trimming an old tool result or rewording an early message during the wait for a summary is a mistake, even though that content will soon leave the request. The Claude API goes on checking the turns that are kept against the version of the summarized messages it received in the compaction request. This holds for on-demand compaction (beta `compact-2026-09-04`), where nothing ahead of the `compaction` block is transmitted after adoption. Treat the summarized range as frozen from the time the compaction request goes out until those messages are dropped.